Lena coordinates a product design studio. She wants a plugin adapted so it can reach the studio's schedule, inbox, design files and dashboards, and she asks what terms a connector lookup would use for each.

Anthropic's cowork-plugin-customizer skill, found in the anthropics/knowledge-work-plugins repository, keeps a category-to-keyword mapping for `search_mcp_registry`, the tool that searches the MCP directory for available connectors. The entries that fit her studio are these:

- `calendar` maps to `["google calendar", "calendar"]`
- `email` maps to `["gmail", "outlook", "email"]`
- `design-graphics` maps to `["figma", "sketch", "design"]`
- `analytics-bi` maps to `["datadog", "grafana", "analytics"]`

Each of these four lists pairs product names with a general word. A search for her design tool would pass the mapped list as `keywords`:

```json
{ "keywords": ["figma", "sketch", "design"] }
```